A nightly export at a board-game rules assistant writes Claude spend into a database table. After the developer asked for a finer breakdown, inserts began failing on a column that forbids empty values, and batches outgrew their buffer.

The finer breakdown explains both failures. On `GET /v1/organizations/analytics/cost`, in the beta Usage and Cost Analytics API, `group_by[]=cost_type` splits rows by kind of cost and `group_by[]=token_type` splits token cost by token type. With either one specified:

- `cost.requests` is `null` on every row.
- `limit`, the page size, doesn't apply to these two dimensions, so a page can hold more than `limit` rows.

The fix is to allow nulls in the request-count column and to size each batch from the rows actually returned. For request counts, send a second query without those two dimensions.